On her first week at an architecture firm's IT team, Hana reads an agent's settings and sees two kinds of helper mentioned. One kind comes with an identifier and a version number, the other does not, and she asks what separates them.

The `anthropic_beta_agent` data source in the Anthropic Terraform provider (public beta) exposes the multiagent configuration of Claude Managed Agents, which distinguishes inline agents from predefined agents. Inline agents are defined when an agent spawns session threads, or in a workflow run's plan, and they are not saved. Predefined agents are saved agents, each resolved to a specific version.

The schema follows that difference. Under `multiagent.multiagent_20261001`, both `subagents.enabled` and `workflows.enabled` have `inline_agents`, which says whether inline agents can be defined, and `predefined_agents`, a list whose entries carry `id` (String) and `version` (Number).